A marketing lead chats with Claude through top-level messages in her team's Slack channel. After a quiet afternoon, Claude no longer seems to know what they were drafting, yet it still recalls the team's conventions.

In Claude Tag, Claude working in Slack, top-level messages outside any thread are handled by the channel's own session. Claude replaces that session after about an hour with no activity in the channel or its threads, or when the channel's configuration has changed since the session started. It also replaces a session once it's about a day old, waiting until the channel and the threads it's working in have gone quiet. These times are approximate and can change.

Channel memory and the channel's history are unaffected. The only visible effect is that Claude no longer carries what the previous session was working on.